A small software team runs its test suite on its own build server and lets an agent request a run. The PHP service executes the tests fine, but the developer has been pasting the outcome back as an ordinary chat message, with nothing tying it to the request.

Claude Managed Agents has a dedicated event for this. A custom tool is one that your code runs; the agent's request arrives as an `agent.custom_tool_use` event. Reply with a `user.custom_tool_result` event whose `customToolUseID` is the ID of that request, so the output is linked to the call it answers. In the PHP SDK:

```php
// $event is the agent.custom_tool_use event
$client->beta->sessions->events->send(
    $session->id,
    events: [
        [
            'type' => 'user.custom_tool_result',
            'customToolUseID' => $event->id,
            'content' => [['type' => 'text', 'text' => 'All 42 tests passed.']],
        ],
    ],
);
```

Check `evaluated_permission` first: confirm an `ask` before running the tool, and never run or answer a `deny`.